Marta looks after the Macs at a consulting firm. She is tidying up an old device profile and finds the switch that decides whether analysts can hand Claude longer jobs, such as a market study or a report draft. She wants to know whether to keep it.

In the managed configuration of Claude Desktop on 3P (third-party), that switch is the boolean key `coworkTabEnabled`, shown in the app as "Allow tasks". It lets Claude work on longer tasks like research, analysis and documents. It has existed since version 1.9659.0 and defaults to `true`, so tasks are allowed when the key is absent.

The key is deprecated. It is accepted until December 17, 2026, and its replacement is `desktopHome`. Marta should move this setting to `desktopHome` before that date instead of copying `coworkTabEnabled` into her new profile.